**The `tracerProvider` key**

The `tracerProvider` key selects which OpenTelemetry tracer provider an Anthropic PHP SDK client uses. A tracer provider is the OpenTelemetry object that supplies tracers and carries the span processor, so it determines where spans go. The key belongs at the top level of the array passed as `openTelemetry` to the `Anthropic\Client` constructor, and its value is the provider object itself.

```php
use Anthropic\Client;

$client = new Client(openTelemetry: ['tracerProvider' => $tracerProvider]);
```